A partnerships analyst at a crypto exchange has labeled revenue from many small partners, most with only a handful of transactions each. The finance team asks whether every partner needs its own income line.

The TRES Finance plugin for Claude Code answers this through a consolidation principle in its `tres-erp-rule-suggestions` skill, which designs ERP rules that map transactions to accounts. For low-volume partner tags, Claude suggests a catch-all. Revenue or partner tags with few transactions, meaning fewer than 50, should be grouped into a generic income account.

The grouping has one exception: it applies unless the user wants dedicated rules. A partner tag with 12 transactions would be proposed for the generic income account, but if the team wants that partner's revenue booked separately, it can ask for a dedicated rule.